Tax season is weeks away, and a bookkeeping app's receipt-categorizing feature will soon see far more traffic. Its developer opens the Claude Console for Claude Platform on AWS, reads the current ceilings without trouble, and finds no way to ask for more.

On the **Rate limits** page, viewing limits bypasses IAM action checks, while **Request higher limits** does not. `ListAccountRateLimitIncreaseRequests` authorizes seeing the button, and `CreateAccountRateLimitIncreaseRequest` authorizes sending a request. The button also needs the Claude Console's Admin role.

```json
{
  "Effect": "Allow",
  "Action": [
    "aws-external-anthropic:ListAccountRateLimitIncreaseRequests",
    "aws-external-anthropic:CreateAccountRateLimitIncreaseRequest"
  ],
  "Resource": "*"
}
```

Both actions are account-scoped, so a statement whose `Resource` is a workspace ARN does not grant them. Neither has a public API route, which means the developer sends the request from the page and cannot script it.